"Understand and extend an inherited spreadsheet" is a Claude Academy use case, filed under Finance and listed at 15 minutes. It shows how to get Claude to explain a spreadsheet's existing formulas and structure, and then add new data while keeping the original logic intact. The use case deals with the hidden complexity that inherited files carry: formulas that reference other formulas, assumptions buried across several tabs, and calculations that cascade in ways nobody documented.